**A colleague said that if I read only one file in the Zoom plugin's Windows Meeting SDK skill, it should be the architecture pattern doc. Is that right?**

Your colleague matches the skill's own ranking. The `zoom-meeting-sdk-windows` skill, part of the partner-built Zoom plugin in anthropics/knowledge-work-plugins, labels `concepts/sdk-architecture-pattern.md` "THE MOST IMPORTANT DOC" and places it first in its quick start path. The skill says the file teaches a universal formula that applies to all Zoom Windows Meeting SDK features: get a controller, implement an event listener, then register and use it. It also claims that a developer who understands this formula can implement any feature by reading the SDK's `.h` header files.